**Q: As far as I remember, an admin key can edit anything in a Claude org. Doesn't that include our OpenTelemetry export settings?**

It doesn't. In a Claude Console organization, creating, editing or deleting an OpenTelemetry destination through the Admin API is a sensitive action, and so is adding or removing a workspace on one. The credential to send is an access token with the `org:admin` scope, for example on `POST /v1/organizations/telemetry_destinations/{destination_id}`.

A Console Admin API key is turned away from these requests whether **Allow API keys to perform sensitive actions** is on or off, because it has no user or service account behind it. A tool restricted to API keys needs that setting on plus an organization-scoped personal key or service account key. Enabling the setting means a leaked key can perform sensitive actions as well.